The `computer` tool implementation in the Anthropic Computer Use Demo, the tool through which Claude acts on the desktop, serves as a working example of scaling. It demonstrates how to scale both images and coordinates from higher resolutions to the suggested resolutions. The demo's README sets those suggestions by recommending against screenshots above XGA/WXGA, with XGA being 1024x768.